**Does a linked customer's zero data retention carry over?**

*Since the customer is the one paying Anthropic under linked billing, their zero data retention and their own agreements cover the requests we run for them, correct?*

They don't. With linked billing (beta), a customer connects its Claude Console organization to your platform, but the requests run in your organization and only the charges go to the customer. As a result, the customer's retention settings, including zero data retention, don't apply, and neither do its encryption keys or its business associate agreement (BAA). Content is handled under your organization's agreement with Anthropic. For this reason you shouldn't link customers who need HIPAA, FERPA, or CMEK coverage during the beta.